**Q: I run reports before the month is over, and in other tools my sales always look like they fell off a cliff. How does Anthropic's report-builder skill handle that?**

The skill, part of the small-business plugin, has an output template that warns about this case: a month-to-date figure compared against a full prior month always looks like a collapse. Claude is told either to compare like-for-like or to label the figure. The template's example shows month-to-date sales against the prior month's same-day figure:

```
**Sales** — USD 21,400 month-to-date through Jul 27 (prior month same-day: USD 19,800, up 8%)
```

Claude is never to show a partial period against a full one without saying so. According to the template, that mistake has sent owners into a panic over a number that was fine.